Shipping a leaner system prompt or tool list saves tokens for new Claude API sessions but can hurt sessions that are mid-run. Each one pays a single cold prompt cache miss, and wherever the preserved-thinking check on thinking blocks is enforced, its requests are rejected until those blocks are dropped. The remedy is to split by conversation age: new conversations receive the new bytes, and in-flight conversations continue with their stored `system` and `tools` bytes.